Model support for Claude's computer use tool, in at least one tool version, spans these IDs: `claude-fable-5-2`, `claude-mythos-5-2`, `claude-fable-5-1`, `claude-mythos-5-1`, `claude-fable-5`, `claude-mythos-5`, `claude-opus-5-6`, `claude-opus-5-5`, `claude-opus-5`, `claude-sonnet-5-6`, `claude-sonnet-5-5`, `claude-sonnet-5`, `claude-haiku-5-5`, `claude-haiku-4-5-20251001`, `claude-opus-4-8`, `claude-opus-4-7`, `claude-opus-4-6`, `claude-sonnet-4-6` and `claude-opus-4-5-20251101`. The tool provides screenshots and mouse and keyboard control. Versions are not interchangeable across models: Claude Opus 5.5 on the Claude API, for instance, accepts only `computer_toolset_20260801`.